A CAD administrator is preparing a workstation for a first parameter sweep and wants to know what Claude reads about the live connection before it sends anything to the model.

In the Claude for Manufacturing plugin, the `design-space-explore` skill tells Claude to load `reference/cad-adapter.md` at Step 1. The file describes the CAD backend behind the interface and the connector behaviors to read before making the first call.

Those behaviors can disrupt a run. One known failure is that the connector replays an earlier script, so geometry nobody asked for appears, or read-only calls fail with "cannot modify." Claude then stops and asks the user to restart Fusion, and the skill points to this same file for that case. The only backend is Autodesk Fusion on the desktop with the document open. The connector cannot work with Fusion's web client.